**How can I tell if the advisor's output was cut off? I see no `stop_reason` in the result.**

The field shows up only when the advisor tool definition sets `max_tokens`. Without that parameter, the Claude Messages API advisor tool (beta, header `advisor-tool-2026-03-01`) leaves it out. Set the cap like this:

```json
{"type": "advisor_20260301", "name": "advisor", "model": "claude-opus-4-8", "max_tokens": 2048}
```

Both result variants, plaintext `advisor_result` and encrypted `advisor_redacted_result`, then include `stop_reason`. It reports why the advisor sub-call ended, that is, the separate inference pass in which the advisor model writes its guidance. You will typically see `"end_turn"`, or `"max_tokens"` if the advisor ran into the cap. The values are the same ones used by the top-level Messages API `stop_reason`.